A systems programmer was weighing whether to move an existing codebase to another programming language. A colleague mentioned that someone had been scheduled to speak about a rewrite at a Claude event in Tokyo, but could not remember the title or the speaker.

The session was "Rewriting Bun in Rust" at Code w/ Claude 2026 Tokyo. Jarred Sumner of Anthropic was scheduled to present it on the Founder stage, which was one of the event's tracks along with the Builder stage and the workshops. The agenda placed it at 15:30–16:00 Japan Standard Time (JST).

That slot overlapped two other items. The workshop "Agent Battle: Mine the most diamonds in 45 minutes" ran from 15:00 to 15:45, and the closing reception began at 15:45. An attendee who wanted all of Jarred Sumner's talk had to leave or skip that workshop and join the reception late.